**I've got three nested try/except blocks for fallback credit retries in Python. Is there a flatter structure?**

Put the attempts in a list of `(messages, token)` pairs and loop. Fallback credit (Claude Platform beta) bills a refused request's retry on another model at cache read prices when it sends the refusal's token. Order the list: continuation with token, original with token, original with `None` (left out if server tools ran).

```python
def send(model, messages, token=None):
    return client.beta.messages.create(
        model=model,
        max_tokens=1024,
        cache_control={"type": "ephemeral"},
        messages=messages,
        fallback_credit_token=token or anthropic.omit,
        betas=["fallback-credit-2026-07-01"],
    )

for index, (retry_messages, retry_token) in enumerate(attempts, start=1):
    try:
        response = send("claude-opus-4-8", retry_messages, retry_token)
        break
    except anthropic.BadRequestError:
        if index == len(attempts):
            raise
```

Success breaks out, a 400 advances, and the last 400 is re-raised. Anthropic's example also uses `send` for the first request, to `claude-opus-5-5`, so `max_tokens`, top-level `cache_control` and the beta header stay identical.